**Q: Can Claude Cowork draft our post-webinar content automatically each week, even with my laptop shut?**

It can run weekly, but not against a local folder while the laptop is off or asleep. To use a folder on your computer during a scheduled task, keep the computer on and awake with the Claude desktop app open.

Create the task by opening Scheduled in the sidebar or by asking Claude. This example uses `/repurpose-webinar`, a custom skill you saved earlier:

```
Set up a scheduled task: run /repurpose-webinar every Friday at 9am against the newest transcript in the Webinars folder, and write the blog, thread, and social drafts to that webinar's folder.
```

Pick a time for the morning after your webinar.